Ingrid is moving from sales to marketing and no longer wants her laptop logged in to the sales pipeline tool that Claude used in her chats.

That tool is a plugin's remote MCP (Model Context Protocol) server in Claude Desktop on 3P, and she signed in to it outside **Code**. To end such a sign-in, she goes to **Plugins**, selects the plugin, opens the server's page from **Connectors**, and clicks **Disconnect**.

Two things can follow. Claude Desktop removes the sign-in from her device. It also revokes the sign-in at the authorization server, the service that issued it, but only if that server supports revocation. If the sales tool's authorization server doesn't, **Disconnect** clears the laptop without revoking anything on the server side.